**What does the Python side look like when CI uses federation? Where do I pass the key?**

You don't pass one. In a GitHub Actions job set up for Workload Identity Federation (WIF), which exchanges GitHub's identity token for an Anthropic access token, run `pip install anthropic` and build the Python client with no arguments:

```python
import anthropic

client = anthropic.Anthropic()

message = client.messages.create(
    model="claude-opus-5-6",
    max_tokens=1024,
    messages=[{"role": "user", "content": "Hello, Claude"}],
)
print(next(block.text for block in message.content if block.type == "text"))
```

The client takes `ANTHROPIC_FEDERATION_RULE_ID`, `ANTHROPIC_ORGANIZATION_ID`, `ANTHROPIC_SERVICE_ACCOUNT_ID`, `ANTHROPIC_WORKSPACE_ID` and `ANTHROPIC_IDENTITY_TOKEN_FILE` from the job's environment. An earlier step must have written GitHub's token to that file. The script itself holds no secret while it calls `claude-opus-5-6` on the Claude API.